A modeler searches the working folder for a separate valuation spreadsheet and finds none, only the forecast workbook she built earlier. Nothing is missing under Anthropic's initiating-coverage skill, in the equity-research plugin of anthropics/financial-services. The Task 2 financial model file, `[Company]_Financial_Model_[Date].xlsx`, holds both the original modeling tabs and the valuation tabs that Task 3 added. According to the Task 5 (Report Assembly) reference, this single Excel file contains all quantitative data needed to assemble the report. The workflow tells Claude to open it with the XLSX skill, its tool for reading Excel files, and confirm that six tabs exist: Revenue Model, Income Statement, Scenarios, DCF, Sensitivity Analysis and Comparable Companies. The modeler's valuation numbers are therefore in tabs of her own workbook.